A freelancer inherits the codebase of a wedding seating-chart tool that calls Claude Opus 5.5 from a dozen files. The client wants a quote for upgrading to Claude Opus 5.6, and no file may be touched until that quote is approved. Searching by hand for risky calls would take the afternoon.

Claude can run the check itself. This command asks it to list what would break in the move:

```text
/claude-api list what breaks moving to claude-opus-5-6. Don’t edit code.
```

The target model is given as `claude-opus-5-6`, and the final sentence tells Claude to leave the code as it is. That suits the freelancer, who needs findings for an estimate and no modifications yet. Once the client agrees, the Claude Opus 5.6 migration guide is the reference for updating the code.